`intent_match` holds the result of searching Claude's reply for `<intent>` tags in Anthropic's Python ticket classification example. When the search succeeds, the code takes the captured group and trims its whitespace. When the tag is absent, the conditional expression yields `""` and no error is raised. The variable `summary_match` gets identical treatment for the `<summary>` tag.

```python
summary = summary_match.group(1).strip() if summary_match else ""
intent = intent_match.group(1).strip() if intent_match else ""
```